The engineering team at a logistics company maintains an internal dashboard, and staff keep pasting meeting notes into it by hand. A developer is asked to find out whether meeting information from MeetGeek.ai, the AI-powered meeting assistant the company already uses, could flow into their own software instead. The MeetGeek MCP Server, listed in the Claude marketplace, is aimed at this kind of user. Its listing says that it enables developers and organizations to integrate meeting data and AI-generated insights directly into their internal tools, workflows and applications. Both kinds of material are covered: the meeting data and the insights that AI generates from it. The route is programmatic, since the server is built on the official MeetGeek API.